`iss` is a parameter that `auth.claude.com` includes on every redirect to your app in Claude Platform OAuth (beta). It comes from RFC 9207, authorization server issuer identification. Error redirects include it too, next to `error`, `error_description`, and `state`. A different standard, OAuth 2.0 (RFC 6749), applies to the authorization code flow, the token endpoint, and error responses. The redirect error `user_profile_already_linked` is an exception, because it isn't a standard OAuth 2.0 error.